**We're a 12-person company looking at Claude's Team plan. A coworker told me Claude Cowork only comes with the premium seats. True?**

That's mistaken. Claude Cowork, where you hand Claude multi-step tasks on your files and tools, is included in both standard and premium seats on the Team plan, and so is the Slack plugin. Anthropic lists Team at $20 per seat per month for teams of 2 to 150, so a group of 12 falls within the range. The plan also includes self-serve seat management and extra usage at API rates. Usage limits apply, the $20 figure doesn't include applicable tax, and price and plans are subject to change at Anthropic's discretion.